MCP servers, skills, hooks, subagents and slash commands are five kinds of automation for Claude Code. Someone deciding which of them to add to a project can get suggestions across all five from one marketplace plugin that analyzes the codebase first. That plugin, listed on claude.com, is named Claude Code Setup, and these five categories make up the range of its recommendations.